**Coordinate clicks and frame resolution**

Coordinate clicks, paired with `screenshot` and `zoom`, are how a model such as `claude-opus-5-6` works in the browser use tool (`browser_toolset_20260801`) when the accessibility tree holds no useful node. That gap often appears with canvas-rendered interfaces, embedded video or remote-desktop surfaces, heavily virtualized lists, and elements inside cross-origin iframes. Claude supplies only a position in the viewport. The executor, which is the application code that drives the browser, has to work out which frame that position falls in.